Writing onboarding notes for new consultants, a training lead hears conflicting reports. Some staff say they can run Cowork sessions on machines that Anthropic hosts, and others say that was switched off.

They are describing running Cowork in the cloud, in which members run Cowork sessions in Anthropic-hosted remote environments. It is enabled or disabled for an organization, and the Claude Compliance API records each change. `org_cowork_remote_enabled` means members were allowed to run those sessions, and `org_cowork_remote_disabled` means they no longer can.

An administrator lists the changes through the `activity_types[]` query parameter, which accepts either name or both:

```http
GET /v1/compliance/activities?activity_types[]=org_cowork_remote_enabled
```

These types are separate from `org_cowork_enabled` and `org_cowork_disabled`, which concern Cowork itself.